**Q: Besides balance, cash and net income, which linkages have to net to zero in the 3-statement-model skill?**

Anthropic's 3-statement-model skill, in the financial-services GitHub repository, lists four more core linkages that must always equal zero:

- Cash monthly vs annual: Closing Cash (Monthly) − Closing Cash (Annual)
- Retained earnings: Prior RE + NI + SBC − Dividends − BS Ending RE
- Equity financing: ΔCommon Stock/APIC on the balance sheet − Equity Issuance in financing cash flow
- Year 0 equity: Equity Raised (Year 0) − Beginning Equity Capital (Year 1)

RE is retained earnings, NI is net income, SBC is stock-based compensation, BS is the balance sheet, APIC is additional paid-in capital, and Δ means the change in a balance. Formula details are kept in the skill's `references/formulas.md` file.